**Managed Settings and connector permissions in Claude Code (Enterprise)**

Managed Settings policies in Claude Code add a layer on top of Enterprise connector permissions, the custom-role rules for tools on connected apps. The two compose by most-restrictive, so a connector tool can be called without a prompt only when both allow it. One exception applies: in Claude Code sessions in Claude Desktop that run locally or over SSH, a role's "Always ask" level adds no confirmation. Connector permissions cover members whose role is set to "Custom."